# Reference: per-model region overrides in Claude Code

When Claude Code uses Google Cloud's Agent Platform, a `VERTEX_REGION_CLAUDE_*` environment variable overrides the region for one model. Two naming patterns exist, so the spelling depends on the model family.

**Version, then family.** All Opus and Sonnet variables follow this order, and so does Claude 3.5 Haiku.

| Model | Variable |
| :- | :- |
| Claude 3.5 Haiku | `VERTEX_REGION_CLAUDE_3_5_HAIKU` |
| Claude 3.5 Sonnet | `VERTEX_REGION_CLAUDE_3_5_SONNET` |
| Claude 3.7 Sonnet | `VERTEX_REGION_CLAUDE_3_7_SONNET` |
| Claude Opus 4 | `VERTEX_REGION_CLAUDE_4_0_OPUS` |
| Claude Sonnet 4 | `VERTEX_REGION_CLAUDE_4_0_SONNET` |
| Claude Opus 4.1 | `VERTEX_REGION_CLAUDE_4_1_OPUS` |
| Claude Opus 4.5 | `VERTEX_REGION_CLAUDE_4_5_OPUS` |
| Claude Sonnet 4.5 | `VERTEX_REGION_CLAUDE_4_5_SONNET` |
| Claude Opus 4.6 | `VERTEX_REGION_CLAUDE_4_6_OPUS` |
| Claude Sonnet 4.6 | `VERTEX_REGION_CLAUDE_4_6_SONNET` |
| Claude Opus 4.7 | `VERTEX_REGION_CLAUDE_4_7_OPUS` |
| Claude Opus 4.8 | `VERTEX_REGION_CLAUDE_4_8_OPUS` |
| Claude Opus 5 | `VERTEX_REGION_CLAUDE_5_OPUS` |
| Claude Sonnet 5 | `VERTEX_REGION_CLAUDE_5_SONNET` |
| Claude Opus 5.5 | `VERTEX_REGION_CLAUDE_5_5_OPUS` |
| Claude Sonnet 5.5 | `VERTEX_REGION_CLAUDE_5_5_SONNET` |
| Claude Opus 5.6 | `VERTEX_REGION_CLAUDE_5_6_OPUS` |
| Claude Sonnet 5.6 | `VERTEX_REGION_CLAUDE_5_6_SONNET` |

**Family, then version.** Fable and the newer Haiku models reverse the order.

| Model | Variable |
| :- | :- |
| Claude Fable 5 | `VERTEX_REGION_CLAUDE_FABLE_5` |
| Claude Fable 5.1 | `VERTEX_REGION_CLAUDE_FABLE_5_1` |
| Claude Fable 5.2 | `VERTEX_REGION_CLAUDE_FABLE_5_2` |
| Claude Haiku 4.5 | `VERTEX_REGION_CLAUDE_HAIKU_4_5` |
| Claude Haiku 5.5 | `VERTEX_REGION_CLAUDE_HAIKU_5_5` |

Opus 4 and Sonnet 4 are written `4_0`, while Opus 5 and Sonnet 5 use a bare `5`.

Several variables arrived in specific Claude Code releases: v2.1.280 added the one for Opus 5.5, v2.1.284 for Sonnet 5.5, v2.1.293 for Haiku 5.5, v2.1.321 for Fable 5.2, and v2.1.354 for Opus 5.6 and Sonnet 5.6.